What `.type` holds on an `APIStatusError`, the Claude API SDK error for a non-2xx response, is the name that the API itself gave the failure. Typical values are `"invalid_request_error"` for bad request format or parameters, `"authentication_error"` for an invalid or missing API key, `"rate_limit_error"` for too many requests or a monthly spend cap, and `"overloaded_error"` for a temporarily overloaded API. It is an API name, distinct from SDK class names like `RateLimitError`.